**Should I run `str()` on every handler's output for consistency?**

In my Python code for `computer_toolset_20260801`, some handlers give back text and one gives back a list, and the mix bothers me.

**Answer:** Leave it mixed. A `tool_result`'s `content` for the Claude API's computer use tool takes either a string or a list of content blocks. `screenshot` answers with a list containing an image block, which has to stay a list. Actions like `left_click` and `type` answer with short strings such as "clicked at (120, 45)" or "typed: hello". With a dispatcher named `handle_computer_action` that calls the right handler, one assignment covers both forms:

```python
# A string, or a list of content blocks such as the screenshot image
result["content"] = handle_computer_action(block.name, block.input)
```